**A chat interface to Tines' automation**

Teams that want to reach the full automation capabilities of Tines by conversation can do so in a secure chat environment that carries the platform's connectivity and workflow power. Anthropic's customer case study describes this conversational interface as a universal AI copilot running on Claude Sonnet. Tines, which serves security and IT teams, calls the feature Workbench.